A recipe collection agent logs every address its allowlist function sees. The developer notices the log has fewer entries than the browser's history: nothing appears when Claude steps back a page, refreshes, or follows a link.

That is expected with the browser toolset in the Anthropic Python and TypeScript SDKs (beta). The URL policy, passed as `url_policy` or `urlPolicy`, examines just the URL in each `navigate` call. The SDK calls it for no other action, and it skips the policy when `navigate` receives `"back"`, `"forward"`, or `"reload"`.

The policy is not a network control. To check clicked links, submitted forms, redirects and a page's own requests, the developer intercepts requests in the driver (the code operating the browser) using the same rules. Egress policy on the container blocks what the driver can't see.